**MCP tool annotations**

Annotations are hints that a Model Context Protocol (MCP) server attaches to a tool for the benefit of the host, the application that connects to the server, such as Claude for Desktop. They can say that the tool only reads data and that the data comes from an outside service. With that information a host can, for example, run the tool without asking the user to confirm each call. Annotations are not guarantees, so a host should rely on them only for servers it trusts.